Thinking clearing is one of several server-side operations on the Claude API that cannot fail the preserved-thinking prefix check. Server-side compaction, context editing and text that the API injects belong to the same group. The check tests whether the conversation before a replayed thinking block is unchanged, and it runs on the request in the form the client sent. Anything the API adds or rewrites on its own side falls outside that comparison.